**Q: A colleague mentioned that Conductor, the plugin in the Claude marketplace, has tools for suggesting titles and internal links, plus something called content profiles. Did she have that right?**

She did. The tool list for the Conductor MCP (Model Context Protocol) server includes `suggest_title_and_meta_descriptions` and `suggest_internal_links`, along with `update_draft_internal_links`. Content profiles have four tools of their own: `create_content_profile`, `get_content_profile`, `list_content_profiles` and `update_content_profile`. The listing names these seven tools without defining a content profile or documenting each tool's inputs. They sit in the same server as Conductor's brand analytics tools, such as `ai_brand_insights`, which belong to a plugin whose stated purpose is to "Analyze your brand presence and sentiment in AI".